# Worked example: a quarterly deck from house rules and PowerPoint

A retailer wants slides that summarize quarterly results using its own margin rules. The rules live in a custom Agent Skill, a folder of instructions, scripts and resources uploaded to the Claude API. The task pairs custom domain logic with document generation, a good case for two Skills in one request. Anthropic's `xlsx` Skill stays out because no spreadsheet is produced, and unused Skills impact performance.

```python
client = anthropic.Anthropic()

try:
    response = client.messages.create(
        model="claude-opus-5-6",
        max_tokens=4096,
        container={
            "skills": [
                {
                    "type": "custom",
                    "skill_id": "skill_01AbCdEfGhIjKlMnOpQrStUv",
                    "version": "skver_01AbCdEfGhIjKlMnOpQrStUv",
                },
                {"type": "anthropic", "skill_id": "pptx", "version": "latest"},
            ]
        },
        messages=[{"role": "user", "content": "Create a presentation from these totals: ..."}],
        tools=[{"type": "code_execution_20250825", "name": "code_execution"}],
    )
except anthropic.BadRequestError as e:
    if "skill" in str(e):
        print(f"Skill error: {e}")
    else:
        raise
```

Three choices in this Python SDK call need explaining.

First, the totals travel in the user message. Skills execute in the code execution container, which has no network access, so the margin script cannot query the retailer's sales API. The script must also rely on pre-installed packages, since nothing can be installed at run time.

Second, the custom entry is pinned. The `skver_` value was copied from the response that created the version, and the List Skill Versions API would also supply it. Version IDs are always strings, so the value stays quoted if it moves into a JSON or YAML config, numeric-looking or not.

Third, the handler separates failures. A bad request whose text contains `skill` gets Skill-specific treatment, and every other bad request is raised again.